**What Claude Desktop reports for a sandbox from the SSH host's own settings**

Where the policy has no sandbox, the check in Claude Desktop 4.16336.0 or later of a sandbox turned on by the host's managed settings reports only `cannot_start` and `unsupported`. The messages, `/status` value and event match those for a policy's sandbox. The **Sandbox** row appears only after a report, and a fix is checked in a new session. No report isn't proof that the sandbox runs. To confirm, the user asks Claude to run the two commands documented under "Check that sandboxing works".